The code execution feature of the Claude API, which runs code in a sandbox, became free on February 17, 2026 when used with web search or web fetch. The free treatment depends on that pairing, and standalone code execution usage has its own pricing. On the same date, web search and web fetch gained dynamic filtering. Dynamic filtering uses code execution to filter results before they reach the context window, which improves performance and reduces token cost.